**What a listed skill tells you in the Claude API**

A skill's identifier, name, latest version, origin and timestamps all appear in the sample success response of the Claude API's beta List Skills endpoint, `GET /v1/skills`. The identifier is `id`, for example `skill_01JAbcdefghijklmnopqrstuvw`. The name is `display_name`, the latest version is referenced by `latest_version_id`, and the timestamps are `created_at` and `updated_at`. The origin is `source`, given as an object, and `type` is `"skill"`. One item of `data` looks like this:

```json
{
  "id": "skill_01JAbcdefghijklmnopqrstuvw",
  "created_at": "2024-10-30T23:58:27.427722Z",
  "display_name": "display_name",
  "latest_version_id": "latest_version_id",
  "source": {
    "type": "custom"
  },
  "type": "skill",
  "updated_at": "2024-10-30T23:58:27.427722Z"
}
```